A memory store attached to a Managed Agents session in the beta Claude API is mounted for both reading and writing unless another mode is chosen, because `read_write` is the default. When the agent should be able to consult a store without changing it, `read_only` mounts that store as a read-only filesystem instead. The choice between the two is held in the `access` field of the session's `memory_store` resource.